Claude Platform on AWS is subject to the standard Claude API rate limits, which cap the requests an organization can make over a period of time. Billing works differently on this platform, and so does the management of limits. One feature is also absent: Fast mode is not available on Claude Platform on AWS, so developers there cannot use it.